# Comparison: three kinds of streaming for Claude Code mods

Claude Code 2.1.333 (November 30, 2026) added streaming in three places for mods, the plugin extensions that call Claude Code through `$`. They differ in where the pieces come from.

| Source of the pieces | Feature | What it does |
|---|---|---|
| An HTTP response | `$.http.stream` | Reads the body as it arrives |
| A model | `$.model.stream` | Reads a completion piece by piece as it is written |
| Another mod | Streaming noun methods | Written by the providing mod as `async function*` |

A noun is something one mod provides for others to call. When a streaming method declares a second parameter with no default, that parameter is handed `{ signal }`. On a noun's events, `next.origin` gained `agentId` and `tool_use_id`, which tell a hook which subagent or tool call asked.

The related non-streaming calls grew in the same release. `$.http.fetch` began accepting `{ base64 }` request bodies, a `timeoutMs` of up to ten minutes, and `redirect: "manual"`. `$.model.complete` gained `schema` for JSON replies and `thinking` for extended thinking, and its results began naming the model that answered.

A mod that displays session status beside streamed output can also read `promptCache`, added to `$.session.usage()` and `session.measure`. The field covers three points: whether the prompt cache is warm, when it expires, and why it last missed.